Last quarter, comparing a second prompt for a Claude-powered job-posting rewriter meant duplicating the test script, renaming output folders by hand and accidentally overwriting the first run. The developer wants the next eval to avoid that.

`shared/evals/report/runner-scaffold.mjs`, the starter runner in the Claude API skill, is already shaped for hillclimbing, the loop in which successive variants of an app are scored against a baseline. Its command line takes `--variant`, `--model`, `--reps` and `--timeout-s`. Filenames carry the repetition number, as in `traces/<id>_rep<k>.json`, and runs can resume. It also handles frozen pairwise references and treats `_state.json` as read-only.

Together these make a later `v2` a matter of one flag, not a refactor. Variant directories must be named exactly `baseline` or `v<N>`, because the report builder silently ignores names such as `v1-better-prompt`.